**Q: Is it true the model should reason through the evidence before giving a vulnerability a severity label? And what cutoffs do I use?**

That's right. Anthropic's guide "Using LLMs to secure source code" advises having the model write out its answer to each severity question, such as reachability, preconditions and authentication, before assigning a severity. Going through the evidence first keeps it from anchoring on the bug class ("SQL injection, so critical") and inflating the severity to match.

The guide offers these thresholds as a starting point, to be adjusted to your system. Zero preconditions with unauthenticated remote access is critical or high. One or two preconditions, or an authenticated path, is medium. Three or more preconditions, or local-only, is low.